A freelance web developer approves the UAC prompt while installing Anthropic Sandbox Runtime (srt) on Windows, then watches the terminal sit busy for several minutes. He wonders what it is doing.

After its elevated step, `windows-install` makes his user profile readable to sandboxed commands, except for credential stores. It does this as him, without elevation, and on a large profile the first run takes minutes. Before starting, it prints one line saying so, naming the configuration files that can hold feed tokens and the ways out.

To skip the grant, he passes `--skip-profile-grant` to the install. To undo it later:

```powershell
srt-win profile forget
```

The sandbox works without the grant; its commands simply read nothing in the profile. The srt README says to read its guidance on shared machines before installing on a computer several people use.